Building a report that puts a person's name beside every cloud session from the Claude Enterprise Compliance API takes two lookups and tolerates gaps. If a user owns the remote session, the `user` field already identifies that person. If an agent owns it, as with a Claude Tag session begun by a Slack mention, `user` is `null` and the candidate is `started_by_user`. That field is filled only on agent-owned sessions with a recorded human starter, so some Claude Tag rows can stay unattributed.